**Two requests that the Claude API treats alike**

Picture two copies of one conversation that ends in a plain user question. One includes the assistant's earlier thinking blocks (its reasoning), and the other never had them. Some models process the first copy as if it were the second. Sending the blocks is allowed, but a user message other than a tool result removes them from the request as processed. Models with this default strip earlier thinking: Claude Haiku 4.5, plus Claude Sonnet 4.5, Claude Opus 4.1, Claude Opus 4 and Claude Sonnet 4 wherever those are still served.